A developer who wants OpenTelemetry (OTel) trace context to travel along with Model Context Protocol (MCP) messages puts the W3C Trace Context keys in the `_meta` field. The OTel semantic conventions for MCP name `_meta` as the carrier, and the same convention is documented on the MCP side by proposal SEP-414, which was created on 2025-04-25 and reached Final status. Because that proposal is preserved as accepted, later protocol changes are found in the current MCP specification and its changelog.